**`allowedPluginMarketplaces` in a Claude Desktop bootstrap response**

`allowedPluginMarketplaces` is the key that a bootstrap server returns to deliver organization plugins and skills to Claude Desktop over the network. A bootstrap server is the HTTPS endpoint an organization hosts to give each user their configuration as JSON. The key isn't the only delivery route: plugins and skills can also reach the app through the `org-plugins/` directory on the filesystem.